The remote Microsoft 365 connector for Claude Desktop on 3P requests delegated Microsoft Graph permissions. Its read permissions include:

- `User.Read`: the signed-in user's profile
- `Mail.Read`, `Mail.Read.Shared`: mail in the user's and shared mailboxes
- `Calendars.Read`, `Calendars.Read.Shared`: events in the user's and shared calendars
- `Files.Read.All`: OneDrive and SharePoint files the user can access
- `Sites.Read.All`: SharePoint site content the user can access
- `Chat.Read`, `ChatMessage.Read`: Teams chat messages the user can access

The list also has `offline_access`, which lets the desktop refresh its token without prompting again. Write permissions appear on the same consent screen.